# Decision guide: who approves a change to MCP governance docs?

Use these questions to route a documentation change through the Model Context Protocol (MCP) Governance Working Group (WG). A SEP is a proposal made through MCP's SEP process, and a Process SEP is the kind used for governance changes.

**1. Is the page owned outside the WG?** The WG proposes the change to that owner, and the owner decides.

**2. Does the meaning stay the same?** Typos, clarifications, broken-link fixes and rewordings that leave meaning intact are editorial. WG Leads land these autonomously, with a documented rationale. The category is narrow by intent: a change to the meaning, scope or applicability of an existing rule is substantive.

**3. For anything beyond editorial work, find the route:**

| Change | Route |
| - | - |
| Amendment to the Governance document | WG consensus to recommend → Lead Maintainer proposes → amendment procedure |
| Substantive revision to another governance doc | WG consensus to sponsor → Process SEP → Core Maintainer vote |
| New governance policy | WG consensus to sponsor → Process SEP → Core Maintainer vote |
| Contributor ladder structural change | Process SEP route as above, plus a community comment period |
| New doc under `docs/community/` that sets no policy | WG consensus → Core Maintainer approval |
| Code of Conduct content revision | WG consensus → Core Maintainer approval |
| Amendment to the WG's charter | WG consensus → Core Maintainer approval |
| Scope expansion | Core Maintainer approval required |

**4. Is it internal group business?** Meeting logistics and scheduling, the WG roadmap and review-queue submissions, and proposal prioritisation within the WG are autonomous Lead decisions.

**5. Is it a report about a specific Code of Conduct incident?** Individual incidents are handled elsewhere and are outside the WG's scope, even though the WG works on the Code of Conduct text.